The first release of a plugin and its later releases go to different endpoints when a Claude Enterprise pipeline does the publishing. For a plugin the organization does not have yet, the pipeline calls `POST /v1/organizations/plugins`. For each update after that, it places the plugin's ID in the path and calls `POST /v1/organizations/plugins/{plugin_id}/versions`. These are the two publishing calls of the Plugins API, and they accept the `write:plugins` scope on an Enterprise Admin API key.